**How do I see how many tokens Claude spent thinking on a request? I've been trying to back it out from the length of the visible reply.**

There's a more direct route. Look at `usage.output_tokens_details.thinking_tokens` in the Claude API response, which meters thinking spend directly. The condition is that the response has to carry that field, so check for its presence in your logs before you build a report on it. Where it appears, include it in your per-request `response.usage` logging. A representative day of those records then shows thinking tokens as a measured line item in your cost profile, with no need to infer them from how much text the user saw.